CI failed Nadia's pull request even though her code and tests are fine. The complaint is that she left no note telling users what changed.

The anthropic-sdk-rust `CLAUDE.md` says that if `.version-manifest.json` exists, every PR adds a changelog entry or carries the `skip-changelog` label, and CI fails it otherwise. An entry is a new file in `.changelog/` under any name, such as `close-socket.md`. Its first line is a Conventional Commits subject:

```
fix(client): close the socket on timeout
```

Anything more that users need, such as migration notes, follows a blank line as a Markdown body. A footer in that body has no effect, so only a `!` marks an entry as breaking. Release automation moves the entry into `CHANGELOG.md` when it sets the version, so Nadia adds the new file and doesn't edit `CHANGELOG.md` by hand.